# Questions and answers: two things called "webhook" in a Managed Agents project

**Our GitHub repository sends push events to our server, which starts an agent. Is that a Managed Agents webhook?**

It is not. That traffic runs from a third party to you. A GitHub push handler that calls `sessions.create()` is ordinary application code on your side, and Anthropic defines no wire format for it.

**What does the term refer to, then?**

In Claude Managed Agents, a webhook is a notification that travels from Anthropic to you and concerns session or vault state. When a resource changes state, Anthropic POSTs to your HTTPS endpoint. You can use this in place of polling or keeping an SSE stream connected.

**Can the deployment script that configures our GitHub hook also create the Anthropic endpoint?**

Not yet, because there is no programmatic API for managing these endpoints. Someone registers the endpoint in the Console, under Manage -> Webhooks. Rotation of the signing secret is handled on the same page.

**We have middleware that checks one `X-Webhook-Signature` header. Can we reuse it for Anthropic's deliveries?**

That header is not Anthropic's wire format, so verification built around it is wrong. Each Managed Agents delivery is HMAC-signed and comes with three headers: `webhook-id`, `webhook-timestamp` and `webhook-signature`. Hand them over unmodified to the SDK method `client.beta.webhooks.unwrap()` and let it do the check.

**Can one application have both kinds?**

Yes. A GitHub push can reach your own handler, which creates a session, and Anthropic's webhook can later report that the session changed state. Only the second message follows Anthropic's signing scheme.